**The "field: value" format for cited extraction in the Claude API**

The "field: value" format is a prompting pattern that gives each extracted value its own citation. It is needed because structured outputs cannot be combined with citations. The prompt names the fields and asks for one line each, and application code then parses the lines into structured data. This prompt accompanies a lease document that has citations enabled:

```text
Extract these fields from the document: tenant_name, monthly_rent.
Answer with one line per field in the form "field: value", and cite the document for each line. After the colon, write only the value, with no explanation or quotation.
```